Readiness filtering is built into the `cma-server` Service of a self-hosted Claude Managed Agents install on Kubernetes: the Service routes requests to ready servers only. That protection is absent when a load balancer connects to the server pods directly. Such a load balancer must probe `/cma-server/readyz` on every pod and leave out any pod whose answer is `503`.